Code review caught something in Fatima's pull request. Her Go function takes a person out of a group in the Anthropic organization when they change teams, and she had modeled it on the function that adds people, passing the group ID as the second argument. It compiled, since both IDs are strings.

In the Anthropic Go SDK, `client.Organization.RBACGroups.Members.Remove` expects the user ID in that position. This differs from `Members.List` and `Members.Add`, whose positional string is the ID of the RBAC (role-based access control) group. `Remove` takes a context, the user ID and an `anthropic.OrganizationRBACGroupMemberRemoveParams` body. It sends DELETE `/v1/organizations/rbac_groups/{rbac_group_id}/members/{user_id}` and returns `*anthropic.DeletedRBACGroupMember`.

```go
// body is an anthropic.OrganizationRBACGroupMemberRemoveParams
removed, err := client.Organization.RBACGroups.Members.Remove(ctx, userID, body)
if err != nil {
	return err
}
```